To fix a heading or shift an image on a deck that Claude built, you can work directly on the slide. A double-click lets you retype text, dragging moves or resizes an element, and a single click selects it, much as in Keynote or PowerPoint. New tables, shapes, images and text come from the toolbar. In Claude Slides, settings like the selection's color and font appear under Properties.